Two friends starting a museum audio-guide generator open the Claude Platform model list, find more than twenty names on it, and wonder whether an older one is the safer place to begin. Older Claude models might still be available, but where possible a developer should default to the latest four: Claude Fable 5.2 (`claude-fable-5-2`), Claude Opus 5.6 (`claude-opus-5-6`), Claude Sonnet 5.6 (`claude-sonnet-5-6`) and Claude Haiku 5.5 (`claude-haiku-5-5`).

Capacity won't decide between them. Each has a 1M-token context window and a 128K-token max output, which is the limit on the synchronous Messages API. A team unsure which to pick can start with Claude Opus 5.6 for most workloads. An organization that uses zero data retention should check the data retention requirements before choosing Claude Opus 5.6 or Claude Fable 5.2.